**Auditing a harness that is supposed to be append-only**

To confirm that your code never alters earlier turns, you need a signal from the Claude API when a history edit slips through. With Claude Sonnet 5.5 in `"between_tools"` thinking mode, `block_binding` cannot supply it, because the combination returns a 400. Leave `block_binding` out and add just the preserved-thinking beta header. Provided the request comes back without an error, any thinking block whose preceding conversation changed shows up as `thinking_mismatch_allowed`.